Wanting to build his own side panel for Claude Code, a plugin author looks for a working example that opens a pane beside the transcript and responds to a slash command. He needs the names of the interface calls such a plugin relies on.

The `diff` mod is that example. A mod is a Claude Code plugin whose behaviour lives in a hooks module, with hooks written as functions `($, e, next)`. This mod shows the session's uncommitted changes, and it calls seven UI functions on `$`:

- `ui.open`
- `ui.close`
- `ui.focus`
- `ui.invalidate`
- `ui.log`
- `ui.resolve`
- `ui.status`

It also calls `command.register`; the mod registers `/diff` in its `session.start` hook. To see these calls in use, he can read `hooks/register.ts`, which is the module, and its parts under `hooks/`.